**How do I choose where a memory store gets mounted in my self-hosted Managed Agents sandbox? I can't find a path field.**

No such field exists. When `EnvironmentWorker`, the SDK worker that executes tools for a self-hosted Claude Managed Agents environment, claims a work item whose session has memory stores attached, it downloads each one to a directory under `/mnt/memory/`. The directory name comes from the store's name, so a store called "User Preferences" lands at `/mnt/memory/user-preferences/`. Cloud sessions use that same path, and the session's system prompt describes it to the agent. The download authenticates with the per-session `secret` on the work item. Mounting needs the Python, TypeScript or Go SDK, and it is not available on Claude Platform on AWS or Claude Models on Google Cloud (Anthropic managed).